**Worked example: reading three FastMCP function signatures**

In FastMCP, the server framework of the MCP Python SDK, a function's signature tells much of what it does. The Python guide in Anthropic's mcp-builder skill says always to include type hints on parameters and return values, and three of its signatures show what those hints reveal.

The first is a resource, which is data exposed at a URI template:

```python
@mcp.resource("file://documents/{name}")
async def get_document(name: str) -> str:
```

The `@mcp.resource` decorator registers the function, and the braces mark the template variable. The parameter `name: str` is that variable, and the function returns the document's text.

The second is also a resource, with one parameter added:

```python
@mcp.resource("config://settings/{key}")
async def get_setting(key: str, ctx: Context) -> str:
```

`key` comes from the template as before. `ctx: Context` does not appear in the URI; it shows that a resource function can take a `Context` as well. This function returns a configuration value as a JSON string.

The third is a tool:

```python
@mcp.tool()
async def query_data(query: str, ctx: Context) -> str:
    db = ctx.request_context.lifespan_state["db"]
```

Here `ctx` is the route to lifespan resources, the objects set up to persist across requests. The database stored under the key `"db"` is fetched from `ctx.request_context.lifespan_state`.

These signatures use plain types. For validating input, the same guide recommends defining clear Pydantic models and letting their constraints do the checking instead of writing manual validation, as in this field from its full example:

```python
limit: Optional[int] = Field(default=20, description="Maximum results to return", ge=1, le=100)
```